Projection error in a Claude model × effort cost search has been measured in both directions. On the high side, one candidate projected from the incumbent's higher-effort token profile read 2.8× too expensive. Such overstatement is roughly the effort ratio, and redoing the projection with an effort-matched profile reversed the verdict to cheaper than the incumbent (the current passing cell). On the low side, early projections in one program ran about 2× optimistic. Optimistic projections under-prune, leaving too many cells in the search.